A wedding planner's software team has an agent that drafts good vendor follow-up tasks, but it only prints them as text. Someone then retypes each task into the team's project tracker, which already exposes a remote MCP server, an endpoint through which an agent can use the tracker.

The MCP servers field in the Claude Console agent builder for Claude Managed Agents (in beta) closes that gap. Setup has two parts. First, the developer adds the remote MCP server by entering its URL. Second, the developer authenticates the agent so that it can take action on the developer's behalf. The URL tells the agent where the tracker's server is, and the authentication lets it act there for the developer. The retyping step can then be replaced by the agent working through the tracker's MCP server.